**The Bash tool on Windows without Git Bash**

Claude Code's `Bash` tool isn't registered at all on Windows when Git Bash is absent. In that setup, Claude Code enables the `PowerShell` tool automatically. A hook that matches only `Bash`, such as a `PreToolUse` hook that inspects shell commands, never fires there. Matching `Bash|PowerShell` covers both tools, so the same hook also runs for shell commands on such a machine.